Requests from a real-estate listing generator carry two labels for the company's own logs. Someone once found a trick for sending both under one name: write the header twice with different capitalization. After the move to the `anthropic` Python SDK 1.x, only the second label shows up.

Version 1.x merges headers case-insensitively, so `X-Label` and `x-label` are the same header, and the later entry replaces the earlier one. The trick of two casings no longer produces two lines. The fix is one entry whose value joins both labels with a comma:

```python
# Before: relied on both lines being sent
headers = {"X-Label": "rentals", "x-label": "spring-campaign"}

# After
headers = {"X-Label": "rentals,spring-campaign"}
```

The corrected dictionary can go wherever the old one did, such as `default_headers` or `extra_headers`. The change matters only where both values were wanted; if overriding was the intent, the code can stay.